`sessions.retrieve` can fail with 404 or 403 inside a Claude Managed Agents webhook handler, and the handler should catch both. Sessions created under other API keys in the same Anthropic workspace aren't readable by the handler's key. Anthropic's Slack quickstart also advises a dedicated Anthropic workspace for production. Each unrelated session costs one `retrieve()` call to discard, and a workspace containing only this agent's sessions avoids that cost.